An instruction says to change a setting, and the engineer updating a moving company's inventory-estimate agent can't tell where in the configuration it belongs. The location depends on how self-hosted Claude Managed Agents is deployed and on what kind of value it is.

- On Docker Compose, server settings go in `compose.config.yaml`.
- On Kubernetes, server settings go under `server.config` in the server values file, `cma-server-values.yaml`.
- Upgrade items marked Kubernetes name chart values, and those are placed outside `server.config`.

The moving company uses Kubernetes, so the engineer checks each item for that mark before editing: a server setting is nested under `server.config`, and a chart value isn't. Unless an item says otherwise, he edits only the copies in the new release, since the old release doesn't start with a setting that it doesn't support.